**`ANTHROPIC_DEFAULT_OPUS_MODEL` for pinning Claude Opus 5.5 on Amazon Bedrock**

`ANTHROPIC_DEFAULT_OPUS_MODEL` is the environment variable that pins Claude Code's `opus` alias to a specific Amazon Bedrock model ID. An organization that needs zero data retention sets it in managed settings to a Claude Opus 5.5 ID:

```json
{
  "env": {
    "ANTHROPIC_DEFAULT_OPUS_MODEL": "us.anthropic.claude-opus-5-5"
  }
}
```

The `us.` part is a cross-region inference profile prefix, and on Mantle it is omitted. The pin is one of two required steps; the other is a confirmation from the AWS or Anthropic account team.